Two files go missing from a sync preview at a pet-insurance quoting startup. They are `setup/prod-agent.md` and `setup/vault.yaml`, both meant for Claude Managed Agents, while `setup/environment_staging.yaml` shows up as expected.

Each omission follows from how `ant apply`, the file-sync command of the `ant` CLI (2.18.0 or later), reads filenames during a directory walk. The resource kind has to lead the name: `agent.md` and `environment_staging.yaml` match, whereas `staging-environment.yaml` or `prod-agent.md` does not. Renaming the first file to `agent_prod.md` fixes it.

The second file needs a different repair, because a filename never makes a vault, the container that holds credentials. The file must either sit directly in `vaults/` or declare its kind:

```yaml
# setup/vault.yaml
type: vault
display_name: Quoting team
```